# Which request form fits your platform? Updating a vault credential

Update a Credential, the beta endpoint that changes a credential stored in a vault, has example requests for three platforms. Choose by where you reach Claude.

**The Claude API directly.** Call `https://api.anthropic.com/v1/vaults/$VAULT_ID/credentials/$CREDENTIAL_ID` with `Authorization: Bearer $ANTHROPIC_API_KEY`.

**Claude Platform on AWS.** The host changes and includes your region:

```
https://aws-external-anthropic.$AWS_REGION.api.aws/v1/vaults/$VAULT_ID/credentials/$CREDENTIAL_ID
```

The workspace travels in a header, `anthropic-workspace-id: $ANTHROPIC_AWS_WORKSPACE_ID`, and the request is signed with AWS SigV4.

**Google Cloud (Anthropic managed).** The path grows a prefix made of the project, the `global` location and the workspace ID, ending in `/invoke`:

```
https://claude.googleapis.com/v1/projects/$ANTHROPIC_GOOGLE_CLOUD_PROJECT/locations/global/workspaces/$ANTHROPIC_GOOGLE_CLOUD_WORKSPACE_ID/invoke/v1/vaults/$VAULT_ID/credentials/$CREDENTIAL_ID
```

Here the workspace is part of the URL rather than a header. The bearer value is a Google access token taken from application default credentials instead of an Anthropic key: `Authorization: Bearer $(gcloud auth application-default print-access-token)`.

| Platform | Authentication | Workspace in the example |
|---|---|---|
| Claude API | Anthropic API key as Bearer | Not sent |
| Claude Platform on AWS | AWS SigV4 | Header |
| Google Cloud (Anthropic managed) | Google access token as Bearer | URL path |

**What stays fixed.** All three examples send `Content-Type: application/json`, `anthropic-version: 2026-10-21` and `anthropic-beta: managed-agents-2026-04-01`. They also share one JSON body, `{"display_name": "Example credential", "metadata": {"environment": "production"}}`. Moving the call between platforms means changing three things at most: the URL, the authentication, and the way the workspace is identified.